A real-estate app has Claude answer questions about property brochures. In the eval report, the short brochures display right beside the transcript, but a long, photo-heavy one appears only as a link. The developer suspects a typo in the path.

File size can explain it. The full report of the Claude API eval hill-climbing workflow, `report.html`, inlines attachment files under about 2 MB. Larger files stay as download links, which keeps the report from ballooning in size.

Both brochures are declared the same way on their `results.jsonl` rows, the per-case result lines, and no extra setting is involved:

```json
"attachments": [{"kind":"pdf","ref":"baseline/inputs/case_3.pdf","alt":"source doc"}]
```

A 500 KB brochure is embedded in `report.html`, and an 8 MB one is reached through its download link. In either case the `ref` is a path relative to the flow root.